About three hours per week is the saving that Anthropic sales leader Travis Bryant attributes to automating his weekly forecast. The output is a single-page web report built from three inputs: Salesforce's Forecast tab, which supplies opportunity records and submitted commits; BigQuery, which supplies token spend; and a handful of internal documents, which supply notes. A scheduled skill in Claude Cowork gathers all of this, and Bryant refers to it as the Friday forecast.